**Helm chart 3 of the MCP tunnel stack: first publication and digest**

Helm chart 3 for Claude Enterprise MCP tunnels was first published in release 3.0.0, dated December 15, 2026. The chart was named `tunnel`, its version was `3.0.0`, and Anthropic listed this digest for it:

```text
sha256:0a37c8cdadc366611c92db24d0c13bb616484d036acf7454b1d275fe9d92aa17
```

The digest identified the chart, and the two images in the release had digests of their own.